A reader of a clinic memo scaffold can tell which teaching mode was in force, and how the work was split between student and tool, from a line that is never omitted. It reads "Pedagogy mode: [assist/guide/teach] — set by your supervisor's guide," followed by a description of that split. The requirement holds under `assist`, `guide` and `teach` alike, and it comes from the `memo` skill of Claude for Law School Clinics, Anthropic's legal-clinic plugin.